An operations analyst has finished a package of instructions that teaches Claude her team's monthly workflow. Out of habit from software projects, she starts adding setup notes, a cheat sheet and a history of her edits.

The skill-creator skill in Anthropic's financial-services GitHub repository tells her to leave them out. A skill, in its terms, is a modular package built around a SKILL.md file, and it should contain only essential files that directly support its functionality. The guide names extraneous files not to create, including README.md, INSTALLATION_GUIDE.md, QUICK_REFERENCE.md and CHANGELOG.md.

Its reasoning is that a skill should hold only the information an AI agent needs to do the job at hand. Context about how the skill was created, setup and testing procedures, and user-facing documentation fall outside that need, and the guide says extra documentation files just add "clutter and confusion." She deletes the three extra files.